A holding company acquires and sells businesses often, and its access-review service keeps a stale picture of which organizations sit under its Claude Enterprise parent. The list was fetched once at setup.

The Compliance API approach is to relist `GET /v1/compliance/organizations` periodically and compare each result with the previous one. Every pass has to follow the `next_page` token through all pages, sending it back unchanged as `page` while `has_more` is `true`. A pass that stops early would make organizations on later pages appear to have left.

The Activity Feed offers a second signal by surfacing membership events through four activity types:

- `org_deletion_requested`
- `org_deleted_via_bulk`
- `org_parent_join_proposal_created`
- `org_join_proposal_decided`

The service can use the relist for the current set of organizations and query those activity types for the related events.